**Our uptime dashboard never shows Claude Fable 5.2 declines**

*We graph every non-200 response from the Claude Messages API. Users say `claude-fable-5-2` sometimes turns them away, yet the graph stays flat. Is our monitoring broken?*

The monitoring works, but it watches a field that does not change. On `claude-fable-5-2`, safety classifiers may decline a request, and that decline is delivered as HTTP 200. The signal is in the JSON body, where `stop_reason` is `"refusal"`. Count that value:

```bash
stop_reason=$(echo "$response" | jq -r '.stop_reason')
if [ "$stop_reason" = "refusal" ]; then
  echo "declined"
fi
```

Here `$response` holds the body that curl returned. Parse it with `jq`, because `grep` and `sed` break on quotes, escapes and multi-line strings.